A corporate strategist is reviewing a draft that names two obvious rivals and declares the subject company "well positioned". He suspects this is too thin and wants a yardstick to measure it against.

The quality standards for competitive analysis in Task 1 (Company Research) of the initiating-coverage skill supply it. The skill sits in the equity-research plugin of Anthropic's financial-services GitHub repository. The analysis must:

- cover 5-10 specific competitors
- include both direct and indirect competitors
- assess relative positioning on key dimensions
- identify the company's competitive advantages and vulnerabilities
- use specific data and examples

In the skill's terms, direct competitors share the same products or markets, while indirect competitors offer substitute solutions. A draft with two rivals misses the minimum of five, and praise alone omits the vulnerabilities that the standard requires alongside the advantages.